"Using Haiku as a sub-agent", a Claude Cookbook recipe, prompts Claude Haiku 5.5 to present numbers read from PDF page images in tables with the columns Metric | Current Quarter | Prior-Year Quarter | $ Change | % Change. The sample output follows that layout in Markdown, with the first column naming a metric, category or segment. Units and period labels are preserved, and declines are shown in parentheses. Apple's Q4 FY23 total net sales row, for instance, reads $89,498 million, $90,146 million, $(648) million and (0.7%).